A budget of $50 in search fees covers 5,000 successful lookups on the Claude API, because the web search tool is charged at a rate of $10 USD for every 1,000 searches. The number of results does not shrink or stretch that allowance, since each search is counted once. Attempts that end in an error consume none of it. The $50 excludes tokens, however: search-generated content adds standard token costs on top of the per-search charge.